While writing an onboarding wiki page about the team's tools, an engineering manager typed "SOC 2" under the Anthropic API entry and then stopped. A teammate commented, "Which type? There's more than one." The manager had planned to leave it vague.

Guessing is unnecessary, because Anthropic maintains both. Its compliance credentials for commercial products such as Claude for Work and the Anthropic API include SOC 2 Type I & Type II. The wiki line can read "SOC 2 Type I & Type II," exactly as Anthropic states it.

The manager should keep the entry tied to the commercial products, since consumer products such as Claude Free, Pro and Max, including Claude Code used from accounts on those plans, are covered separately. Anyone on the team who wants to see Anthropic's compliance documentation can request copies at Anthropic's Trust Portal.